**When Claude Code's sandbox is enabled but cannot run**

If the sandbox is switched on yet unable to run, Claude Code does not let certain writes to its write-list paths go ahead unasked, and it refuses the unsandboxed fallback there. The writes that now need approval are those from commands the settings exclude from the sandbox. Version 2.1.309 introduced this handling for excluded commands.